Max output for Claude Opus 5.5 is 128K tokens, a figure that applies to the synchronous Messages API. A higher ceiling of 300K output tokens exists in beta, and it has two conditions. The request must go through the Message Batches API, and it must use this beta header:

```text
output-300k-2026-03-24
```

The 300K limit is a batch capability and does not raise the synchronous 128K cap.